**Default file modes fine for a sandbox token?**

*I let the umask decide permissions on the folder holding a Linked billing customer's OAuth access token, and I truncate and rewrite the file on each refresh.*

Change both habits. Anyone holding that token can bill the customer until it expires, so set the permissions explicitly: mode `0700` on the `credentials` directory and mode `0600` on the token file, written by code running as the agent's user.

Truncating and rewriting opens a moment when the agent could read half a file. For each update, write a complete new file with mode `0600` and rename it over the old one. In Python, `tempfile.mkstemp` creates the `0600` file and `os.replace` performs the swap. Linked billing is part of the Claude Platform OAuth beta.